A real-estate listings monitor is moving from a home-made web tool to Anthropic's version. The old request code still defines a custom tool called `browser`, forces Claude to call it on the first turn, and sends a streaming beta header through a shared HTTP client. The first migrated request is rejected.

Each leftover conflicts with the browser use tool (`browser_toolset_20260801`) on the Claude API, and any one of them returns an `invalid_request_error`. A request that uses this toolset can't send the `fine-grained-tool-streaming-2025-05-14` beta header. It can't use a `tool_choice` of type `tool` that names `browser` or one of the toolset's member tools, such as `navigate`. It also can't contain a second browser toolset entry or another tool named `browser`.

To finish the migration, the developer removes that header, drops the forced tool choice, and deletes or renames the custom tool so that exactly one toolset entry remains.